**`Agent` tool input in a Claude Code PreToolUse hook**

`Agent` is the Claude Code tool that spawns a subagent. A PreToolUse hook, a handler that runs before a tool call, receives string fields for it in `tool_input`. `prompt` is the task for the agent to perform, `description` is a short description of that task, and `subagent_type` is the type of specialized agent to use. The optional `model` is a model alias that overrides the default.

```json
{
  "hook_event_name": "PreToolUse",
  "tool_name": "Agent",
  "tool_input": {
    "prompt": "Find all API endpoints",
    "description": "Find API endpoints",
    "subagent_type": "Explore",
    "model": "sonnet"
  },
  ...
}
```